**`./scripts/test` and `./scripts/lint` in the Anthropic SDK for Ruby, compared**

Once `./scripts/bootstrap` has installed the bundle in anthropics/anthropic-sdk-ruby, a contributor has two main checks. The repository's CLAUDE.md describes how they differ.

| | `./scripts/test` | `./scripts/lint` |
|---|---|---|
| What it does | Starts the mock API server and runs the suite | Runs rubocop, `steep check` (RBS) and Sorbet |
| Point to note | The mock, `./scripts/mock`, needs Node | It is exactly what CI runs, so run it before pushing |
| Narrower command | `bundle exec rake test TEST=test/anthropic/…_test.rb` for one file | `srb typecheck --dir examples` for the Sorbet step |
| Known trap | `APIConnectionError` in resource suites | A bare `bundle exec srb tc` |

On the test side, the mock server matters to only part of the suite. The generated `ResourceTest` suites under `test/anthropic/resources/**` talk to it on port 4010, or at the address in `TEST_API_BASE_URL`, and an `APIConnectionError` from them means that the mock is not running. Client, middleware, credentials and helper tests need no server, because they run offline against WebMock. Directory location alone does not decide the matter: `resources/messages/streaming_test.rb` and `resources/beta/messages/streaming_test.rb` sit inside the resources directory, yet they are hand-written and run offline too.

On the lint side, the detail to remember is which files Sorbet reads. In CI it type-checks the examples on top of the signatures in `rbi/`. The bare `bundle exec srb tc` command never examines `examples/`, and that difference is how "green locally, red in CI" has come about. The `--dir examples` form is the one to use after a change to an example or to any signature that an example relies on.